Adoption doubled in one month, and user engagement rose 40-50% weekly as employees discovered new uses. Active users numbered 4,000 out of 10,000 employees, across 15 different job profiles (sales, design, product, customer success and operations). These figures describe the internal AI agent at Block. Anthropic cited them on October 30, 2025 in "Building AI agents for financial services," as an example of framing agents around enhancement rather than replacement.